**Getting a subagent to use Code Mode**

Suppose you run Claude Code with experimental Code Mode on, so that Claude makes tool calls from JavaScript, and you want a subagent to work the same way. Check whether that subagent defines a `tools` list. If it does, the list needs one more entry, the tool that runs the code. A subagent that lists `Read` and `Bash` would end up with this line:

```yaml
tools: Read, Bash, REPL
```

The added entry is named `REPL`.